# Glossary: the vocabulary of Claude Compliance API credential errors

**Admin API key.** A key with the prefix `sk-ant-admin01-...`, created in the Claude Console.

**`authentication_error`.** The `error.type` of a 401 Unauthorized caused by a key that does not authenticate. Its message is `API key is invalid.` when the value matches no usable key, `API key has been deactivated.` when the key was disabled or deleted, and `API key has expired.` when a Console Admin API key is past its expiration date.

**Compliance Access Key.** A key with the prefix `sk-ant-api01-...`.

**`Got:`** The part of a scope error that lists the scopes the key carries. In `Missing required scopes. Got: ['read:compliance_user_data'] Needed one of: ['read:compliance_activities', 'read:org_audit']`, the key holds only `read:compliance_user_data`. Because the message spells this out, nobody has to open claude.ai or the Claude Console to look the scopes up.

**`Needed:`** The label a delete endpoint uses for the scope it requires.

**`Needed one of:`** The label a read endpoint uses for its accepted scopes. Any single scope on the list is enough.

**`permission_error`.** The `error.type` of a scope failure, returned with 403 Forbidden. The key in `x-api-key` is valid, but none of its scopes is one the endpoint accepts.

**`read:org_audit`.** A read-only audit scope that covers every Compliance API read endpoint, and that therefore shows up in each `Needed one of:` list.

**Standalone organization.** A Claude Console organization without a parent organization. It cannot create a Compliance Access Key, so remedies that call for one do not apply to it. It can query the Activity Feed with a Console Admin API key created while the Compliance API was enabled.